Six pieces of information are required to list a notebook in the Claude Cookbooks: a title, a description, its location measured from the repository root, its authors given as GitHub usernames, a date and its categories. In YAML they become `title`, `description`, `path`, `authors`, `date` and `categories`:

```yaml
- title: Example Notebook Title
  description: Brief description of what this notebook covers and teaches users.
  path: category/notebook_name.ipynb
  authors:
  - github-username
  date: 'YYYY-MM-DD'
  categories:
  - Category Name
```

Together these fields make up one entry in `registry.yaml`.